**Q: Our team keeps a style guide in a knowledge base and our screens in Figma. Can the ux-copy skill in Anthropic's Design plugin use those?**

It can, provided the connectors are connected. With a knowledge base connected, the skill tells Claude to pull your brand voice guidelines and content style guide, and to check for existing copy patterns and terminology standards.

With a design tool connected, it tells Claude to view the screen context in Figma to understand the full user flow, and to check character limits and layout constraints from the design.

Neither connector is required. The Design plugin's commands, including `/ux-copy`, also work standalone when you describe your design or paste screenshots. The plugin is in Anthropic's GitHub repository anthropics/knowledge-work-plugins.